After a rebrand, the operations lead at a regional bus company wants the stored materials in the call center reviewed, updated and regrouped by script, since there are too many to handle singly.

The Asset Library tag of the Zoom Contact Center API is the group of operations for this. It has 12 of them, as listed in the Contact Center reference of the Zoom plugin, a partner-built Claude plugin in Anthropic's knowledge-work-plugins repository. It manages two resources:

```
/contact_center/asset_library/assets
/contact_center/asset_library/categories
```

On each path, GET lists and POST creates. Appending `{assetId}` or `{categoryId}` selects one record, which GET reads, PATCH updates and DELETE removes. A script could begin with `listAssets` and `listAssetCategories`, then call `createAnAssetCategory` or `updateAnAsset` as needed. Those ten operations are joined by two more, one that duplicates an asset and one that deletes asset items.